Tier 2 ("commitment to be fully supported") in SEP-1730, the Model Context Protocol (MCP) SDK tiering proposal created on 2025-10-29, has feature and maintenance requirements that are looser than Tier 1's. The SDK must pass 80% of conformance tests and implement new protocol features within six months. Its maintainers must track and manage issues actively, and the SDK must have at least one stable release. SEP-1730 has Final status and preserves the design as accepted.